The scopes `read:project_tags` and `write:project_tags` control an Enterprise Admin API key's access to the Claude Enterprise project tag endpoints, which are in beta. `read:project_tags` covers `GET` requests, and `write:project_tags` covers `POST` requests. A third scope, `read:analytics`, is needed if you plan to get project IDs from the Analytics API. All scopes must be requested up front, since none can be added to the key later.